**`body_truncated` and `body_length` in the Claude Desktop on 3P export**

`body_truncated` and `body_length` are attributes on body events in the OpenTelemetry export of Claude Desktop on third-party (3P). When an inference request or response body is cut, `body_truncated` is set to `"true"` and `body_length` holds the full length in characters. The cut happens because, in the Claude and Code tabs, the export by default limits captured model responses, tool content, and request and response bodies to 61,440 characters each. User prompts are exempt from this limit and are not cut. The `otlpAttrMaxChars` key changes the limit.